When a legal matter team needs its precedents and prior drafts kept from one conversation with Claude to the next, Anthropic points to Projects, a persistent workspace. Recurring jobs, for example intake triage or a weekly sweep of regulatory updates, can be automated with scheduled tasks. For multi-document work (a batch of contracts to triage, a product feature to clear for launch, a board note on regulatory developments), the legal connectors and plugins are available in Claude Cowork.